Zocks, which connects Claude to client data used by financial advisors, has two contact tools among the eight on its Claude marketplace listing. Both names begin with the prefix `contacts`:

```
contacts_search_contacts
contacts_get_contact_details
```

The first name is built on the verb `search` and the second on `get`. The other six Zocks tools carry the prefixes `meetings` and `ai_results`.